**How much of our CRM can Claude Tag see?**

I'm in sales ops. My guess was that connecting the CRM opens the whole database, or else that it mirrors the access of whoever is asking.

**Answer:** What decides it is the login your admin used to connect the CRM. Claude Tag, meaning Claude added to a channel as @Claude, sees only the CRM data that this login can see. A record outside that login's view is out of Claude's reach. To find out what is available in a particular channel, send:

```
@Claude what can you access from this channel?
```

If a customer you expect is missing, ask your admin to check that connection.